**Carry-over when a background session's process stops or restarts**

Carry-over in Claude Code determines what survives when the process of a background session (a session in agent view, research preview) stops or restarts. Background shell commands and background subagents that Claude started in the session pass to its next process. Running monitors stop with the process, and so do shell commands that a subagent started. A dynamic workflow continues only when Claude relaunches it.